The practice profile is the configuration that the employment-legal `cold-start-interview` skill writes at the end of setup in Anthropic's claude-for-legal repository. Claude follows the template structure at `${CLAUDE_PLUGIN_ROOT}/CLAUDE.md` and saves the completed profile to the plugin config, creating parent directories as needed. Its key sections are the jurisdictional footprint, the hiring and termination review triggers, the high-risk flags, and the jurisdiction-specific escalation table.